**Before and after an Enterprise admin's first Claude Science Set up**

Whether Enterprise members can add their old Claude Science app projects to Claude depends on timing. Before the first run of **Set up**, the answer follows the admin's choice in the standalone app, and it's no if the admin never chose. During **Set up**, the default flips to yes and has to be switched off by anyone who doesn't want it. This describes Enterprise organizations without HIPAA, FERPA, customer-managed encryption keys (CMEK), zero data retention for Claude Code, or an unsupported data and compliance configuration. The setting involved is **Allow members to add previous Claude Science app work**.